**What `await runner` does in the Anthropic TypeScript SDK**

When only the final assistant message of a tool-using conversation matters, the `BetaToolRunner` from the beta `toolRunner()` method can be awaited directly. Doing so reads the stream eagerly, which `done()` does not do, and resolves to that last assistant message. The shorthand is equivalent to an explicit method call, and the method's name is `runUntilDone()`.

```ts
const finalMessage = await runner;
// equivalent to: const finalMessage = await runner.runUntilDone();
```